When the Zoom Contact Center Android SDK behaves inconsistently from one screen of an app to another, the timing of initialization is the thing to check. The Zoom plugin for Claude lists this problem in its Contact Center Android troubleshooting guide under the heading "SDK Works Inconsistently Across Screens" and states the cause as "SDK initialized too late." The remedy it prescribes is to move the SDK's initialization into `Application.onCreate`.